**The PowerShell tool in Claude Code**

The PowerShell tool, currently in preview, lets Claude run PowerShell commands natively inside Claude Code. Its starting state depends on the platform. On Windows without Git Bash it is enabled automatically. On Linux, macOS and WSL it is opt-in, and it needs PowerShell 7 or later: `pwsh` must be installed and present on the `PATH`.